# Code review: varying effort on each turn of a Claude Opus 5.5 agent

The Python change under review builds a Claude API request body and picks an effort level for each turn:

```python
request["output_config"] = {"effort": effort_for_this_turn}
```

**Problem.** This line undermines prompt caching, which reuses the unchanged prefix of a request. A change to `output_config.effort` is treated like a change to thinking parameters, and it invalidates the messages cache, the tier that holds the conversation history. Turning thinking on or off between requests does the same on all models. Each time `effort_for_this_turn` differs from the previous value, the history has to be cached again.

**Requested change.** Keep the top-level setting fixed, and express an adjustment as a system message with empty content, appended after the cached prefix:

```python
messages.append({
    "role": "system",
    "content": [],
    "output_config": {"effort": effort_for_this_turn},
})
```

Requests that use this message need the beta header `mid-conversation-output-config-2026-07-01`.

**Model check.** Claude Opus 5.5 supports the message. The full set is Claude Fable 5.2, Claude Mythos 5.2, Claude Fable 5.1, Claude Mythos 5.1, Claude Opus 5.6, Claude Opus 5.5, Claude Opus 5, Claude Sonnet 5.6, Claude Sonnet 5.5 and Claude Haiku 5.5 (thinking on only). A route that targets a model outside this set should pin its thinking and effort settings for all requests.

**Author's question.** The author asked whether writing the model's default effort into the top-level request would break existing cache entries created without it. It would not: stating the default explicitly is equivalent to omitting the field, so pinning the default costs no cache hits.